**So under the Claude for Financial Advisors CLA I keep ownership of what I write, and Anthropic just gets a license?**

Yes, with one addition about who is licensed. In the Individual Contributor License Agreement (CLA) v2.2 for Anthropic's Claude for Financial Advisors project, the contributor reserves "all right, title, and interest" in and to their contributions. The exception is the license granted in the agreement, and it goes to two groups: Anthropic, PBC itself and recipients of software that Anthropic distributes. Everything outside that license stays with the contributor.